A law school clinic sends updates about the same case to clients, to the supervising professor and to courts, and these readers call for different levels of attorney oversight. In Anthropic's claude-for-legal repository, the legal-clinic plugin ties supervision to the audience of each summary and takes the rules from `~/.claude/plugins/config/claude-for-legal/legal-clinic/CLAUDE.md`, the clinic's config file. The skill that applies this routing is `status`, whose argument is `client`, `internal` or `court`, as in this call:

```
/legal-clinic:status court
```